**What should I measure besides the score when my change relies on a tool?**

*New to evals. I'm improving a Claude agent by encouraging it to use a lookup tool, rerunning the eval after each edit. Is the score column all I need?*

Add a second column for engagement: how often the mechanism actually fired that round. Here that means the rate of tool calls; for other changes it might be memory writes or artifacts produced. The score answers "did it help," while the engagement rate answers "did it happen at all," and the two should never share a column. A wiring probe run before the loop shows only that the tool *can* be used. The per-round rate shows that it *was* used in that particular run.